Thirty franchise channels at a fitness chain gained the same scheduling plugin on one afternoon. The developer is puzzled, since her code attached nothing and manual attachments to channels are supposed to be refused.

A channel rule can produce this pattern. In Claude Tag, a Bundle holds things like plugins, credentials, and repositories, and a channel rule applies one Bundle in many channels at once. Claude Tag read-only mode refuses attaching an ordinary Bundle to a channel by hand, but it doesn't cover channel rules. A person who sets one can still give Claude that Bundle's access in a channel.

The mode doesn't fully lock the access that Bundles give, so her review should include channel rules alongside direct attachments. Read-only mode is part of the Claude Tag API, which is in beta and available to Claude Enterprise organizations only.